Printing a long answer bit by bit lets a reader begin before the Claude API has finished sending it. In the Anthropic Ruby SDK this takes one line once `client.messages.stream` has returned a stream: iterate over its text pieces and print each. The loop has to run on a stream that is still unconsumed, so it belongs ahead of any call to `stream.accumulated_message`. The helper that provides the pieces is `stream.text`.

```ruby
stream = client.messages.stream(
  model: :"claude-opus-5-6",
  max_tokens: 64000,
  messages: [{ role: "user", content: "Tell a short story about a fox" }]
)

stream.text.each { |text| print(text) }
```